The Zoom Meeting SDK is the choice for embedding the Zoom meeting experience in a developer's own app, outside the Zoom client, according to the Zoom Apps SDK skill in the partner-built Zoom plugin of Anthropic's knowledge-work-plugins GitHub repository. Two responsibilities come with it. The developer's website or desktop app hosts the meeting UI, and the developer handles signature generation server-side.